`Plugin "<name>" is on in project settings but isn't installed here` is a line in the **Errors** tab of Claude Code's `/plugin` panel. It appears for a plugin that the project's `.claude/settings.json` enables and that you haven't installed. Install it from your shell, where `<marketplace>` is the catalog the plugin comes from:

```shell
claude plugin install <name>@<marketplace> --scope project
```

Next, type `/reload-plugins` in your Claude Code session. The error entry goes away, and the plugin appears under **Installed**.